**I set `ending_date=2026-03-31` expecting all of March in my chat project usage rollup. Is the 31st included?**

It isn't. On the Claude API's Get Chat Project Usage endpoint (`GET /v1/organizations/analytics/apps/chat/projects`, Claude Enterprise plan, `read:analytics` key), `ending_date` is the exclusive end of the range. To cover all of March 2026, send `starting_date=2026-03-01` with `ending_date=2026-04-01`.

The value is a UTC date in YYYY-MM-DD format and is valid only together with `starting_date`. It can be at most today, and at most 366 days after `starting_date`. Leave it out and it defaults to today; that default is resolved once, when the first page is served, and the same value is reused for the rest of the pagination sequence.